**`BetaRefusalFallbackMiddleware` in the Anthropic Python SDK**

`BetaRefusalFallbackMiddleware` adds client-side refusal fallback to an `Anthropic` client. When a safety classifier blocks a Claude Fable 5 request and the turn ends with `stop_reason: "refusal"`, the middleware retries it on the next model in the list it was given. That list is the fallback chain. Install the middleware once, when the client is constructed; individual `client.beta.messages` calls then need no `betas` argument. It cannot be combined with the server-side `fallbacks` parameter, so choose one or the other.

```python
from anthropic import Anthropic, BetaRefusalFallbackMiddleware

client = Anthropic(
    middleware=[BetaRefusalFallbackMiddleware([{"model": "claude-opus-4-8"}])],
)
```